For GitHub Actions workflows to use Workload Identity Federation on Claude Platform, GitHub Actions is registered with the organization as an identity provider. The registration carries a name, the issuer URL `https://token.actions.githubusercontent.com`, and `{"type": "discovery"}` as the way Anthropic fetches signing keys. It produces a federation issuer. With `org:admin` access, the Python SDK method that performs it is `client.organization.federation.issuers.create`:

```python
client = anthropic.Anthropic()

issuer = client.organization.federation.issuers.create(
    name="github-actions",
    issuer_url="https://token.actions.githubusercontent.com",
    jwks={"type": "discovery"},
)
print(f"issuer_url: {issuer.issuer_url}")
```